Reading, updating, and configuring a CRM can be done by talking to Claude in plain language, in place of moving through screens and menus. The Claude marketplace offers this for Zoho's cloud sales and customer platform through the Zoho CRM connector, whose listing says it provides Claude with secure access to the user's Zoho CRM.